Kofi has defined a research agent in Managed Agents (beta) and holds its ID, but nothing has run yet. He wants to hand it a question about national park entrance fees, the same one he already gave to a team of agents.

Running a question takes two calls in the Python SDK. First he creates a session, which ties the agent to an environment. Then he sends the question as a `user.message` event:

```python
solo_session = client.beta.sessions.create(
    agent=solo.id, environment_id=env.id, betas=BETAS
)
client.beta.sessions.events.send(
    solo_session.id,
    betas=BETAS,
    events=[{"type": "user.message", "content": [{"type": "text", "text": QUESTION}]}],
)
```

Here `solo` is his agent, `env` is an environment made with `client.beta.environments.create`, and `BETAS` is the betas value passed on each call. He does not need a second environment: the Claude Cookbook orchestrator-pattern notebook uses one `env.id` for both its team session and its solo session.